Memory stores in Claude Managed Agents (beta) can be touched in two ways that the limited-sandbox restrictions treat differently. A store that is mounted keeps working for the agent in a cloud sandbox with `limited` networking, because the memory store restrictions apply only to Claude API calls. Changing memory stores with API calls from sandbox code is the affected case; deleting a memory store that way, for example, fails with a key from any organization.